**Claude Code v2.1.257 and network working directories**

Claude Code v2.1.257 is the version boundary for how network paths are handled as working directories. Before v2.1.257, Claude Code accepted a network path as a working directory if the path was reachable. From that version on, it refuses network paths such as `\\server\share` without looking them up, whether they come from `/add-dir`, `--add-dir` or `permissions.additionalDirectories`.